# Decision guide: building a streaming tool agent on the Claude Messages API

**You want a quick look at streamed output.** Use the `ant` CLI, where `--stream` turns streaming on:

```bash
ant messages create --stream \
  --model claude-opus-5-6 \
  --max-tokens 1024 \
  --message '{role: user, content: "Hello"}'
```

**You want to print text from Python.** The Anthropic Python SDK offers the `client.messages.stream()` context manager, whose `text_stream` yields text fragments:

```python
import anthropic

client = anthropic.Anthropic()

with client.messages.stream(
    max_tokens=1024,
    messages=[{"role": "user", "content": "Hello"}],
    model="claude-opus-5-6",
) as stream:
    for text in stream.text_stream:
        print(text, end="", flush=True)
```

**You need the arguments of a streamed tool call.** Claude requests a tool in a `tool_use` block, and that block's deltas have the type `input_json_delta`. Their `partial_json` field holds an incomplete JSON string such as `{"location": "San Fra`. Concatenate the fragments before parsing them.

**The response stopped with `max_tokens` during tool use.** The output limit cut Claude off. Raise `max_tokens` and retry the request.

**The response stopped with `pause_turn`.** Server tools such as web search can lead to this stop reason. Pass the paused response back unmodified in another request, and the conversation continues.

**Calls keep arriving with invalid input.** Missing information about the tool is the most common reason. During development, add detail to the `description` in each tool definition. When completed calls must match the tool's `input_schema`, enable strict tool use by setting `"strict": true` in that definition. The word "completed" matters here: the match applies to finished calls, so a `max_tokens` cutoff still needs its own handling.